**`code_execution_20260120`**

`code_execution_20260120` is a version of the code execution tool in the Claude beta Messages API, declared in `tools` as a `BetaCodeExecutionTool20260120` object. It adds REPL state persistence to version `code_execution_20250825`. REPL state persistence applies with programmatic tool calling, and it means that the state of the Python interpreter, such as variable bindings, persists across requests that reuse the container.